Claude Sonnet 4.6 and Claude Opus 4.6 reach few executors when named as the advisor in the Claude API's beta advisor tool. The advisor is the model that gives strategic guidance, and the executor is the model that receives it and continues the task. `claude-sonnet-4-6` advises two executors only: Claude Sonnet 4.6 and Claude Haiku 4.5. `claude-opus-4-6` advises three: Claude Opus 4.6, Claude Sonnet 4.6 and Claude Haiku 4.5. Pairing either advisor with any other listed executor causes a `400 invalid_request_error`.